The `"us"` value of `inference_geo` keeps model inference on US-based infrastructure and prices the request at 1.1x the standard rate on Claude 4.6 and later models. Input tokens, output tokens, cache writes and cache reads all take the multiplier. The other value, `"global"`, is billed at standard pricing. This Python SDK call to Claude Opus 5.6 is charged at the 1.1x rate:

```python
client = anthropic.Anthropic()

response = client.messages.create(
    model="claude-opus-5-6",
    max_tokens=1024,
    inference_geo="us",
    messages=[
        {"role": "user", "content": "Summarize the key points of this document."}
    ],
)
```